**A measurement timeline for a Claude Code rollout on Google Cloud**

This sequence arranges Anthropic's measurement advice around the stages of a deployment.

**Before rollout.** Run a short survey of engineers, the first half of a before-and-after pair for satisfaction metrics. The baseline for impact needs no new collection: Anthropic points out that it is already present in the delivery history held in source control and tickets. Decide also what counts as a unit of work. A typo fix and a feature release are each one pull request (PR), so count merged PRs of a defined class, located by labels such as hotfix or feature release, by ticket ID and by whether Claude was involved.

**At rollout.** If the organization uses the Claude apps gateway, the self-hosted service between Claude Code and Claude on Google Cloud, one telemetry destination set there switches telemetry on for signed-in developers. Individual machines need no configuration, and exports carry the verified email and identity provider groups from sign-in instead of client-side values. From the Cloud Monitoring console, copy the Claude Code Monitoring template, a ready-made dashboard that shows adoption, coding activity, token usage and estimated spend in one view, by user and model.

**As usage accumulates.** Claude Code's OpenTelemetry data yields all the adoption and usage metrics: activated users and their weekly and daily usage, which reveal depth of use, retention and power users.

**After rollout.** Repeat the survey, covering happiness with Claude Code, perceived time savings, confidence in output and friction, and continue with regular user check-ins. Compare throughput, cycle time and review speed with the baseline, and add qualitative measurements on specific bodies of work. Where finished work is not a PR, such as a service cutover or an incident closed at its root cause, count it once, where it lands.